**Code review: web tool config for a Managed Agent in a `limited` network environment (Python SDK)**

The change under review creates an agent in Claude Managed Agents (beta header `managed-agents-2026-04-01`). Its sessions will run in a cloud environment with `limited` networking whose host list, `allowed_hosts`, is `["example.com"]`.

```python
agent = client.beta.agents.create(
    name="Research Agent",
    model="claude-opus-5-6",
    tools=[{
        "type": "agent_toolset_20260401",
        "configs": [
            {
                "name": "web_search",
                "allowed_domains": ["docs.example.com", "arxiv.org"],
                "user_location": {
                    "type": "approximate",
                    "country": "US",
                    "timezone": "America/Los_Angeles",
                },
            },
            {
                "name": "web_fetch",
                "blocked_domains": ["ads.example.com"],
                "max_content_tokens": 50_000,
            },
        ],
    }],
)
```

**The shape is correct.** Search is confined to an allowlist and localized through `user_location`. Fetch avoids one host, and `max_content_tokens` caps the content it brings back.

**Blocking issue: session creation will return 400.** Under `limited` networking, each `allowed_domains` entry of an enabled web tool must sit within `allowed_hosts`. Neither entry here does. `arxiv.org` is absent, and `docs.example.com` is not covered by `example.com`, because an environment entry without a leading `*.` names exactly one host. Tool entries are the ones that cover subdomains automatically. Changing the environment list to include `arxiv.org` plus either `docs.example.com` or `*.example.com` resolves it. Removing the offending entries from `allowed_domains` is the other available fix. Later session updates that add an uncovered entry hit the same 400.

**Note for ports.** A Java or PHP version writes `allowedDomains`, `blockedDomains` and `allowedHosts`. A C# or Go version writes `AllowedDomains`, `BlockedDomains` and `AllowedHosts`.